The environment picker in Claude Tag, used to pin an environment on a scope such as a Slack channel or workspace, only lists environments scoped to the organization. If the one you want is missing, create it as an organization-shared environment from the **Cloud environments** page in admin settings (`claude.ai/admin-settings`), then pin it on the scope. A new thread's session then runs on the pinned environment. Don't create it at `claude.ai/code`, because environments made there belong to your individual account and never appear in the picker.